**Sending Claude Desktop telemetry to an agency collector**

An agency that runs its own OpenTelemetry collector can have Claude Desktop report to it under Claude for Government. The resulting export delivers data solely to the address the agency specifies. To set this up, an administrator opens the Config page and enters the collector's endpoint in the setting called **Telemetry endpoint**.